`client_id_metadata_document_supported` is a property in OAuth Authorization Server metadata, used in Model Context Protocol (MCP) authorization under protocol revision `2026-07-28`. An authorization server includes it to advertise that it supports clients using Client ID Metadata Documents (CIMD), the registration mechanism in which a client's ID is an HTTPS URL pointing to a JSON document of client metadata. The advertisement looks like this:

```json
{
  "client_id_metadata_document_supported": true
}
```